**I connected with `/remote-control`, not the server command. How do I get that Claude Code session back on my phone?**

Sessions you left connected through `/remote-control` or `claude --remote-control` come back when you resume the conversation in the place where you began it.

In the terminal, run either command:

```
claude --continue
claude --resume
```

If Remote Control fails to reconnect there, see the troubleshooting guidance titled "Couldn't reconnect to your Remote Control session."

In the Desktop app or VS Code, resume the conversation and check whether Remote Control is on. If it's off, run `/remote-control`. That reattaches the conversation to the claude.ai session it already had.